A new credential has just landed with Tomás, a platform engineer at a game studio on Claude Enterprise. Before writing any code, he wants a quick terminal check that it can see the collections holding the studio's plugins.

One curl call to the Claude API's List Plugin Marketplaces endpoint does this:

```bash
curl https://api.anthropic.com/v1/organizations/plugin_marketplaces \
    -H 'anthropic-version: 2026-10-21' \
    -H "Authorization: Bearer $ANTHROPIC_API_KEY"
```

The call has only the URL, a version header and the key as a bearer token. It lists the organization's plugin marketplaces and members' personal ones. The key must be an Admin API key with the `read:plugins` or `read:org_audit` scope, or a Compliance Access Key with `read:compliance_org_data`, a scope accepted only while the Compliance API is enabled. A key without its own organization must add `organization_id`. Claude Platform (Claude Console) organizations and those with HIPAA readiness enabled cannot use the Plugins API, which is limited to Claude Enterprise.